**How does the unit-economics skill in Anthropic's private-equity plugin handle margins, and where does professional services revenue go?**

The skill, published in the anthropics/financial-services repository, builds a margin waterfall that runs from Revenue to Gross Profit to Contribution Margin to EBITDA (earnings before interest, taxes, depreciation and amortization). It includes fully loaded unit economics, which asks what it costs to acquire, serve and retain a customer. Gross margin is also shown by revenue stream: subscription, services and other. Professional services revenue is to be evaluated separately, and the skill gives two reasons: that revenue is not recurring, and its margins are typically lower.